**Rewriting hundreds of help articles: is the Messages API the only route?**

A support team wants Claude to check and revise each of several hundred help articles in the same way. This is a large repeated job and not an agent, so the Messages API can handle it. A second route is Claude Managed Agents, which is also the default choice when the goal is an agent. Before switching, the team confirms that its platform offers Managed Agents, accepts the beta status, and plans to upload the articles or mount the GitHub repository that holds them.